Visitors to an escape-room puzzle designer see Claude's ideas appear as they are generated. One afternoon the text ended with a decline, although two backup models on the list had not been tried.

The tool relies on client-side fallback, Claude Platform's beta SDK middleware for retrying refused requests on other listed models. Streaming adds a requirement: to continue a stream, the middleware must have a credit token. Some refusals come without one, and the stream then ends in the refusal even with fallback models remaining. Which cases lack a token depends on the SDK in use.

Two remedies are available. The application can send the same request again with streaming turned off, or it can handle the refusal in its own code. This developer picked the first: on a refused stream, the page shows a spinner while a non-streaming request runs.